**Directory permissions along a plugin path**

Execute permission is what to restore when a permissions code closes Claude Code's message about a dropped plugin component path. Every directory on the way to the named file or folder needs it for your user, so the check has two parts: the directories that sit above the path, and, for each symlink encountered, the directories that lead to wherever the link points. The case that calls for this is a "path escapes plugin directory" message whose last item is `EACCES`.